The security policy of anthropics/claude-ai-mcp, the GitHub repository about MCP (Model Context Protocol) integration in Claude.ai, does not cover issues with third-party MCP servers. Its Out of Scope list includes the entry "Issues with third-party MCP servers (report to the server maintainer)". Under this policy, then, the report for such an issue goes to whoever maintains the server in question.